Blocking one phone number across every extension in Zoom Phone is handled by a dedicated endpoint in the Inbound Blocked List group, and that endpoint has a granular OAuth scope of its own. The granular scopes reference kept by the partner-built Zoom plugin in anthropics/knowledge-work-plugins states that marking a number as blocked for all extensions needs either `phone:update:inbound_blocked_for_all:admin` or `phone:update:inbound_blocked_for_all:master`.